The CTO of a small travel startup is caught between two demands. Her developers want to keep shipping quickly with AI agents, and her board wants assurance that security has kept up.

Anthropic Deputy CISO Jason Clinton's July 21, 2026 article lists four overarching strategies that Anthropic deployed to secure its software development lifecycle without significantly throttling development velocity:

- Shifting security left, meaning earlier, and fully integrating it with the code development stage.
- Using hard access and identity boundaries to contain the blast radius, the extent of damage a failure can cause.
- Combining automated deterministic reviews with agentic reviews, both before and after production.
- Inserting humans in the loop at the points of highest leverage.

Clinton explains the need: his team must defend a rapidly expanding surface area and harden a lifecycle that has non-deterministic, constantly evolving agents at its heart.